**Do I have to write my own retry loop when a Claude model refuses a request?**

*My app sometimes gets refusals. I assume I have to catch each one and resend it to a different model myself. Right?*

Not necessarily. Server-side fallback, a beta feature on the Claude API and on Claude Models on Google Cloud (Anthropic managed), moves that retry into the API. When a safety classifier refuses the request, the API tries another model and hands you a single response.

Send the `server-side-fallback-2026-07-01` beta header and set the `fallbacks` field, either to `"default"` or to a list of one to three model entries. The header alone does nothing. Only classifier refusals trigger the retry, and a refusal in an excluded category is returned without trying more models.